# Test plan: negative cases for a Compliance API client

These tests send deliberately bad requests to the Claude Compliance API. Each expects HTTP 400 with `error.type` equal to `invalid_request_error`. Assert on those two values, because they are part of the API contract, while message text might be reworded.

1. **Bad version.** Send an empty `anthropic-version` header, then `2026-10`. Any endpoint serves, since all of them reject an empty or unavailable version and repeat the value: `anthropic-version: "2026-10" is not a valid version`.

2. **Oversized page.** Request a `limit` above the maximum. A message such as `limit: Input should be less than or equal to 1000` reports that endpoint's ceiling. List endpoints have separate ranges, so take the test value per endpoint.

3. **Empty time window.** On `GET /v1/compliance/apps/sessions/local`, which lists sessions that run on users' machines, give `created_at.gte` and `created_at.lt` the same timestamp. Expect `created_at.lt must be strictly after created_at.gte.` As a control, swap in `created_at.lte`: that pairing is the only one that permits equal bounds. Moving the upper bound later or removing one bound also clears the error.

4. **Zero truncation size.** On both `GET /v1/compliance/apps/sessions/local/{session_id}/messages` and `GET /v1/compliance/apps/sessions/remote/{session_id}/messages`, send `0` for `tool_use_input_max_bytes` and then for `tool_result_max_bytes`. Valid controls are a positive byte count and `-1`, the server maximum.

5. **Garbage cursor.** Pass `activity_invalid123` as `after_id` or `before_id` to the Activity Feed. Being neither an API-issued cursor nor a well-formed activity ID, it is echoed: `Invalid activity_id format: 'activity_invalid123'`. The chat and chat message endpoints name the parameter instead, as in `Invalid pagination cursor for 'after_id'`.